Finding current information, doing market research for a competitive analysis, and locating examples when documentation falls short all come down to searching the web. The claude-code-setup plugin's claude-automation-recommender skill groups these three needs under one entry in its list of MCP (Model Context Protocol) servers, filed under the heading AI & ML and labeled "Web search and research". The server in that entry is Exa MCP.